Running `claude` with no arguments normally starts a new Claude Code conversation. To land in agent view instead, enable **Open agents view by default** in `/config`, or add the following to `~/.claude.json`:

```json
{
  "defaultToAgentsView": true
}
```

If agent view is turned off, the `/config` option is absent and a value of `true` doesn't open it. The key is `defaultToAgentsView`, which is `false` until changed.